Two kinds of request are costed differently when one Claude model works through a task and consults another. An advisor call uses no prompt cache, and its cost comes from the tokens recorded for it. An agent-loop request does use the cache: whatever prompt came before counts as a cache read, while the tokens it adds count as a 5-minute cache write. Anthropic applies these rules, at list prices, to its internal agentic-coding benchmark, so that the reported costs follow how a customer's organization is metered.